**Q: Where does the DCF skill in Claude's Model Builder plugin get its numbers, and what does it build?**

The `dcf-model` skill retrieves financial data from SEC filings and analyst reports. With that data it builds cash flow projections and includes a WACC (weighted average cost of capital) calculation. The result is a DCF, or Discounted Cash Flow, model, and the purpose of the model is equity valuation. The skill is one of several in the Model Builder plugin, which is listed in the Claude marketplace and also covers LBO, 3-statement and comps models in Excel.